**Vouching and approving in Claude Approvals**

Vouching, in Claude Approvals, is a maintainer's comment on a fork's pull request that lets classifiers such as Code Review run for a commit:

```
@claude approvals rerun <full SHA of the latest commit>
```

It is a different act from approving the pull request. Outside observe mode, if a policy rule covers a changed file, the **Claude Approvals** check can pass only after a maintainer, someone with write access, approves, and that maintainer can't be the opener. A vouched commit without that approval still leaves the check waiting.